**The remote Microsoft 365 connector**

The remote Microsoft 365 connector is an optional feature of Claude Desktop on third-party (3P) that adds a connection to Anthropic when turned on. With it, the app connects to a connector service that Anthropic hosts. The host is the one given in the `url` of the connector's entry, and in the setup steps that host is `microsoft365.mcp.claude.com`.